# Questions and answers on reading veloVI output

These answers follow the veloVI reference of the scvi-tools skill in Anthropic's bio-research plugin (anthropics/knowledge-work-plugins). veloVI models RNA velocity, which estimates where cells are heading from unspliced and spliced RNA. In the code, `scv` is scVelo and `sc` is scanpy.

**How is the output of the complete pipeline plotted?**
The pipeline function `run_velocity_analysis` returns an AnnData object and a model. One plot draws velocity streamlines on the UMAP by cell type, and a second shows latent time, the pseudotime derived from velocity.

```python
adata_velocity, model = run_velocity_analysis(adata)

scv.pl.velocity_embedding_stream(
    adata_velocity,
    basis="umap",
    vkey="velocity",
    color="cell_type"
)
sc.pl.umap(adata_velocity, color="latent_time")
```

**Which genes are behind the velocity?**
In the step-by-step workflow, where velocities are stored under `veloVI_velocity`, scVelo ranks the driver genes for each cell type, and `scv.get_df` retrieves the top names per cluster.

```python
scv.tl.rank_velocity_genes(adata, vkey="veloVI_velocity", groupby="cell_type")
df = scv.get_df(adata, "rank_velocity_genes/names")
```

**What does a poor result look like?**
Streamlines run randomly or chaotically, and nothing correlates with known markers. The reference gives three possible explanations: too few unspliced reads, cells at steady state, or technical issues.

**What if there is no velocity signal at all?**
The troubleshooting table traces this to low unspliced counts. Its remedy is to check sequencing depth and to use kb-python, the kallisto|bustools tool for producing spliced and unspliced counts.

**Why would the velocity point backwards?**
A reversed direction comes from a wrong root assignment, according to the same table. The fix is to set the root cells manually.